**Prototyping finance-specific MCP extensions**

An exploratory, finance-specific extension to the Model Context Protocol (MCP) can be prototyped to check feasibility and sharpen requirements without the prototyping group becoming the default owner of any standards-track deliverable. That is the arrangement for the MCP Financial Services Interest Group (FSIG): discussing and recommending solutions is allowed, and so is building prototypes in collaboration with the relevant Working Groups.